**Tools in the IFTTT integration for Claude**

The IFTTT integration for Claude provides 14 tools, shown here in the order of its Claude marketplace listing:

```
get_user_info
get_services
search_services
get_triggers
get_actions
get_queries
run_action
run_query
search_applets
get_applet
create_applet
enable_applet
connect_service
geocode
```

Six of the names begin with `get_`, two begin with `search_` and two begin with `run_`. The remaining four are `create_applet`, `enable_applet`, `connect_service` and `geocode`.